Ben, a 2L who also clerks part time, dislikes practice books that hold all the answers until the end. By question twenty he has forgotten why he picked what he did on question three.

The `session` skill in the law-student plugin of Anthropic's claude-for-legal repository paces things differently. It tells Claude to run the questions one at a time. After each one, Claude is to explain why the answer is right or wrong. Claude is also told to flag the body of rules that applies when jurisdictions diverge, meaning when different jurisdictions follow different rules on the point. If Ben runs `/law-student:session Evidence 10`, he answers the first question, reads the explanation and any jurisdiction flag, and only then moves to the second.